**Q: What's in the chat summary from cash-flow-snapshot?**

In Anthropic's small-business plugin, the cash-flow-snapshot skill opens its chat summary with a title line, "Cash Flow Snapshot — <date range>". Next come the sources used and the opening balance with its as-of date, or "none on file — net change only" when there isn't one. The forecast follows in this shape:

| Window | Expected | Low | High |
|---|---|---|---|
| 30-day net | AUD X,XXX | AUD X,XXX | AUD X,XXX |
| 60-day net | AUD X,XXX | AUD X,XXX | AUD X,XXX |
| 90-day net | AUD X,XXX | AUD X,XXX | AUD X,XXX |

A short bulleted list under "⚠ Risks flagged: <count>" closes it. Amounts carry the business's currency code, never a bare symbol.